**Claude Platform on AWS is run by Anthropic, so I figured fast mode comes with it even if Bedrock lacks it. True?**

That assumption doesn't hold for this feature. Fast mode is unsupported on both AWS routes, Claude Platform on AWS as well as Amazon Bedrock.

The other clouds offer it with restrictions. On Google Cloud Vertex AI, only Claude Fable 5.2 and Claude Mythos 5.2 have fast mode, with Claude Opus 5.6 added only if the Fast Mode docs page lists it for Vertex AI. On Microsoft Foundry, fast mode for Claude Opus 5.5 is served only hosted on Azure, and it comes as a separate deployment named `claude-opus-5-5-fast`. The first-party Claude API supports fast mode too, including on Claude Opus 5.5 with no beta flag.